Before pointing a workload at Claude Sonnet 5.6 or Claude Opus 5.6, two request details deserve a look because each can produce a 400 from the Claude API. First, faster output is available only where the Fast Mode page lists it for the platform in use, and anywhere else `speed: "fast"` is rejected. Second, schemas for structured outputs and strict tools must stick to real JSON Schema keywords, so an extra such as `nullable` has to go.